**Q: Searching the Claude Java SDK for "BetaRefusalFallbackMiddleware" finds nothing. Is refusal fallback missing from Java? What about C#, Go and PHP?**

**A:** All four SDKs have the client-side refusal fallback middleware (beta), which retries refused requests on other models. The name differs by language, and Java calls it an interceptor.

- **Java:** `BetaRefusalFallbackInterceptor`. Build the state object with `BetaFallbackState.create()` and pass it with `RequestOptions.builder().fallbackState(state)`.
- **C#:** `BetaRefusalFallbackHandler`. The state comes from `BetaFallbackState.Create()` and is passed with `using (state.Use())`.
- **Go:** `betafallback.BetaRefusalFallbackMiddleware()`. The state is `&betafallback.BetaFallbackState{}`, passed with `betafallback.WithBetaFallbackState(state)`.
- **PHP:** `RefusalFallbackMiddleware`, with no `Beta` prefix. Create `new BetaFallbackState()` and supply it either as the `fallbackState` request option or as the constructor's `state`.